A cloud engineer on AWS wants each Zoom recording in her bucket to show which meeting it came from and when recording began. The S3 example in the partner-built Zoom plugin's Recording Download Pipeline (anthropics/knowledge-work-plugins) streams the download into S3 and tags the object:

```javascript
const { S3Client, PutObjectCommand } = require('@aws-sdk/client-s3');
const { Upload } = require('@aws-sdk/lib-storage');

const s3 = new S3Client({ region: 'us-east-1' });

const upload = new Upload({
  client: s3,
  params: {
    Bucket: 'your-recordings-bucket',
    Key: key,
    Body: response.data,
    ContentType: getContentType(file.file_extension),
    Metadata: {
      'meeting-uuid': meetingUuid,
      'file-type': file.file_type,
      'recording-start': file.recording_start
    }
  }
});

await upload.done();
```

`Upload`, from `@aws-sdk/lib-storage`, performs a multipart upload suited to large files, using an `S3Client` from `@aws-sdk/client-s3`. `response.data` is the Zoom download stream. `ContentType` is derived from the file extension, and the metadata keys `meeting-uuid`, `file-type` and `recording-start` answer the engineer's need.